**`tracer_provider:` in the Anthropic Ruby SDK**

`tracer_provider:` is a key of the `open_telemetry:` hash that `Anthropic::Client.new` accepts. It gives the client an OpenTelemetry tracer provider explicitly. A tracer provider is the OpenTelemetry object behind the creation of spans. One value to pass is `OpenTelemetry.tracer_provider`. The key sits at the top level of the hash, beside `traces:`.

```ruby
client = Anthropic::Client.new(
  open_telemetry: {
    tracer_provider: OpenTelemetry.tracer_provider,
    traces: {content_mode: :content}
  }
)
```